**Questions and answers: the `matter-workspace` skill in commercial-legal**

*How is the skill called?*
In the commercial-legal plugin of Anthropic's claude-for-legal GitHub repository, the command is `/commercial-legal:matter-workspace`. Its arguments follow the pattern `<new | list | switch | close | none> [slug]`, where a slug is a matter's short name. The skill dispatches on the first token of `$ARGUMENTS`, so in this call the token `new` selects the action:

```
/commercial-legal:matter-workspace new zenith-renewal
```

*What does `new` ask for?*
It runs an intake interview with seven items:

1. Client
2. Counterparty
3. Matter type
4. Confidentiality level
5. Key facts, in 2–5 sentences
6. Matter-specific overrides to the practice playbook
7. Related matters, given as slugs

*Who counts as the client?*
The client is the party represented, or the internal business unit in an in-house setting. The counterparty is the other side, and a matter can have more than one.

*What is a matter-specific override?*
It is a departure from the practice's playbook for one matter. The skill gives two examples: "client requires 24-month LoL cap not 12" and "counterparty is a strategic partner — relationship-preserving tone".

*Where is matter data stored?*
The plugin keeps it under `~/.claude/plugins/config/claude-for-legal/commercial-legal/`. That directory contains `CLAUDE.md`, the practice-level profile, and `matters/`. Each matter has a `matters/<slug>/` folder, so the call above would use `matters/zenith-renewal/`. Each closed matter has a folder at `matters/_archived/<slug>/`.